Employees at an airline's head office get all HR and IT decisions through one in-house mobile app. Its developer is adding decisions on Claude Enterprise spending requests and wants the app's push message, with the manager's explanation, to be how people hear the outcome.

The Spend Limits API has a flag for this. When your own system notifies the requester, pass `suppress_notification: true` while resolving a spend limit increase request. It applies to approving and to denying. A denial in the Python SDK:

```python
import anthropic

client = anthropic.Anthropic()

increase_request = client.beta.organization.spend_limits.increase_requests.deny(
    "slir_01AbCdEfGhIjKlMnOpQrSt", suppress_notification=True
)
```

An approval takes the same argument alongside the new `amount`. Both calls require an Enterprise Admin API key with the `write:spend_limits` scope. The API covers Claude Enterprise organizations only, not Claude Platform (Claude Console) ones.